A trip planner uses a main agent set up for a traveler's home city and a helper agent that scouts restaurants at the destination. The helper should get results local to the destination and read shorter page extracts, and the developer worries that the two agents' values will be merged.

In a multiagent session on Claude Managed Agents (beta, header `managed-agents-2026-04-01`), these two settings are not combined across agents. `user_location` localizes `web_search` results, and `max_content_tokens` caps how much page content `web_fetch` puts in the context. For each, a thread takes the first value it finds in this order:

1. its own tool configuration
2. the agent that called it
3. the current configuration of the session's agent

Setting both on the restaurant helper's own tool entries makes its values apply. A helper that leaves them unset inherits along that order. Domain lists behave differently: all applicable ones are enforced together.